**Q: Everyone at work keeps saying "MCP" and I'm nodding along. If I take the Claude Academy Vertex AI course, will I learn to build with it, or is it just a quick mention?**

MCP stands for Model Context Protocol, and "Claude with Google Cloud's Vertex AI" on Claude Academy devotes a whole section to it under that name. After an introduction, the lessons cover MCP clients, project setup, defining tools with MCP, the server inspector and implementing a client. Resources get two lessons, one on defining them and one on accessing them. Prompts also get two, "Defining prompts" and "Prompts in the client". An MCP review and a quiz on Model Context Protocol finish the section.